**Honest question from a skeptic: if I hand Claude a task in Italian with no worked examples, should I expect a big quality cliff compared with English?**

A cliff is unlikely. Multilingual support is a stable capability of Claude, available on every model, and Claude keeps strong performance across languages relative to its English results. It is particularly strong on zero-shot tasks, meaning tasks given without examples in the prompt, which is the situation you describe. For Italian, Claude Opus 5.6 scores 99.3% of its own English score on the zero-shot Global-MMLU benchmark, and Claude Haiku 5.5 scores 97.7% of its own. Performance does vary by language, so test the Italian tasks your application will actually send.